Customers of a custom-bicycle shop click "build my spec sheet," wait for the agent, and now and then see a blank page that fills in after a refresh. The backend fetches files the instant the agent stops working.

Claude Managed Agents (beta) has a brief indexing lag: files written to `/mnt/session/outputs/` can appear in `files.list` roughly 1-3 seconds after the `session.status_idle` event. An empty list right after that event calls for one or two retries. In TypeScript (`@anthropic-ai/sdk` >= 0.88.0):

```ts
let outputs = [];
for (let attempt = 0; attempt < 3; attempt++) {
  if (attempt > 0) await new Promise((r) => setTimeout(r, 2000));
  for await (const f of client.beta.files.list({
    scope_id: session.id,
    betas: ["managed-agents-2026-04-01"],
  })) {
    if (f.downloadable) outputs.push(f);
  }
  if (outputs.length > 0) break;
}
```

The loop counts only `downloadable` entries because the listing also holds mounted input files.